# Recipe: keeping trace files clean and train-only (Python)

In eval hill-climbing on a Claude-powered app, an analyzer subagent reads traces (saved transcripts) from the train split and proposes a change. Two pieces of plumbing decide what it actually gets.

**When writing traces, move binaries out.** Base64 or blobs in trace text bloat the file and render as noise. Save each payload to a sidecar file and leave a markdown reference at that point in the turn:

```
![](<path from flow root>)
```

That form is for images; other payloads get a link. The report shows a thumbnail and the analyzer can open the real file. Use a bare placeholder like `<[binary: 12kB]>` only when the payload is not worth keeping.

**When handing over traces, filter them.** The runner traces every case, so `traces/` also contains held-out test cases and must not be passed whole. One safe option is copying the previous round's train files to a scratch directory:

```python
import json, shutil
from pathlib import Path

def stage(prev_round, results_path, scratch):
    train = set(json.loads(Path("_state.json").read_text())["train_ids"])
    scratch.mkdir(exist_ok=True)
    for case_id in train:
        for f in (prev_round / "traces").glob(f"{case_id}_rep*.json"):
            shutil.copy(f, scratch)
    rows = [line for line in results_path.read_text().splitlines()
            if json.loads(line)["prompt_id"] in train]
    (scratch / "results.jsonl").write_text("\n".join(rows))
```

Listing the exact `vN/traces/<id>_rep<k>.json` paths works equally well. Either way, instruct the analyzer to read nothing else under `traces/`.

The function also reduces `results.jsonl`, which carries each case's score on every metric, to train rows. Apply the same restriction to `trajectory/scores.tsv`, the file that tracks each case's movement across all prior rounds, and supply both.